**The "Extract and Comment PR Review" step**

`Extract and Comment PR Review` is the final step of the PR code review example in the Claude Code Base Action README. It uses `actions/github-script@v7` and runs only when the earlier `code-review` step reports a `conclusion` of `'success'`. Its script reads the file named by the `execution_file` output, which is the path to Claude Code's JSON execution log, and parses it. If review text turns up, the script posts it as a PR comment through `github.rest.issues.createComment`. The step begins like this:

```yaml
- name: Extract and Comment PR Review
  if: steps.code-review.outputs.conclusion == 'success'
  uses: actions/github-script@v7
  with:
    github-token: ${{ secrets.GITHUB_TOKEN }}
    script: |
      const fs = require('fs');
      const executionFile = '${{ steps.code-review.outputs.execution_file }}';
      const executionLog = JSON.parse(fs.readFileSync(executionFile, 'utf8'));
```